The Compliance API has directory endpoints and content endpoints, and their reach differs. The directory endpoints cover organizations, users, roles, and groups. With a key that covers the parent organization (the top-level container of a Claude Enterprise tenant), they return data from every linked organization, claude.ai or Claude Console. The content endpoints cover chats, files, projects, project attachments, and sessions, and they serve Claude Enterprise data only. Among them, the chat, file, and project endpoints return claude.ai chats, files, and projects.